**Proving ownership of an npm package to the MCP Registry**

To show that an npm package belongs to a given Model Context Protocol (MCP) server, the author copies the server name from `server.json` into the package's `package.json`. A match between the two values is mandatory. For a server named `io.github.username/email-integration-mcp`, the MCP Registry, currently in preview, looks for that string in the property called `mcpName`:

```json
"mcpName": "io.github.username/email-integration-mcp"
```